Raising a purchase order is the buyer's job in Anthropic's claude-for-manufacturing plugin, and the buyer does it in the ERP, either NetSuite or Infor M3. The `supplier-quote-request` skill only records which supplier bid the buyer chose. For that reason the selection record it writes always carries `false` in `po_raised`, even when the decision is an award. The plugin's supplier-bid contract lists that field as a required boolean.